Why does order matter in an `if`/`else if` chain that handles Claude API errors in TypeScript? Only the first matching branch runs, and a rate-limit error matches both its own class and the parent class that it extends. Narrow checks therefore go at the top: `Anthropic.BadRequestError`, `Anthropic.AuthenticationError` and `Anthropic.RateLimitError`. The broad check that reports `status` and `message` follows them, and that check is for the base class `Anthropic.APIError`.

```typescript
function handle(error: unknown) {
  if (error instanceof Anthropic.BadRequestError) {
    console.error("Bad request:", error.message);
  } else if (error instanceof Anthropic.AuthenticationError) {
    console.error("Invalid API key");
  } else if (error instanceof Anthropic.RateLimitError) {
    console.error("Rate limited - retry later");
  } else if (error instanceof Anthropic.APIError) {
    console.error(`API error ${error.status}:`, error.message); // base class last
  }
}
```